**Decision guide: finding a checklist, commission or comment tool in BoldTrail BackOffice**

The BoldTrail BackOffice plugin for Claude works through the connected BoldTrail BackOffice integration. Its marketplace listing says that it is used to track real estate transactions, to send documents for e-signature, and to keep checklists and commissions moving. This guide matches jobs to listed tool names for checklists, tasks, commissions and comments.

**Is the job about a whole checklist?** For a transaction, the listed names are `add_transaction_checklist`, `add_transaction_checklists` and `delete_transaction_checklist`. For a buyer offer, the name to look for is `apply_buyer_offer_checklist_template`.

**Is it about a task?** A new task on a transaction checklist corresponds to `create_transaction_checklist_task`. Finishing a task depends on what the task belongs to: `complete_transaction_task` names transactions, and `complete_buyer_offer_task` names buyer offers. An exemption from a task corresponds to `approve_task_exemption`.

**Is it about commissions?** The listing shows two commission tools, and both refer to a commission plan. One is `apply_commission_plan`. The other, `assign_commission_plan_to_user`, names a user as the one who receives the plan.

**Is it about leaving a comment?** Two comment tools are listed, and they differ in what they name. A comment on a transaction corresponds to `add_transaction_comment`, while a comment on a transaction task corresponds to `add_transaction_task_comment`.